Someone who wants Claude's help building an application on Amazon Web Services, getting it deployed, and then running it can find a plugin for that in the Claude plugin marketplace. Its skills cover writing infrastructure definitions as code, working with the core AWS services, and handling common tasks. The plugin is called AWS Core, and its listing sits at claude.com/marketplace/plugins/aws-core.